**Worked example: reading the INC-2039 fixture in Anthropic's On-Call Kit**

The GitHub repository anthropics/oncall-kit keeps invented incident threads as test fixtures under `test-fixtures/corpus/threads/`. One of them is `INC-2039.md`. Its heading labels it as fictional, so the incident, its date and its responder, Priya Shah, should not be read as real history. Below its license comments, the file reads:

```markdown
# INC-2039 — 2026-06-14 (FICTIONAL — test fixture)

**alerts-bot** [2026-06-14 14:38] 🔔 `deploy-lag` firing — see #ci-alerts.
**Priya Shah** [2026-06-14]: on it. 👀
**Priya Shah**: error rate by release tag; diffed the release against previous; checked canary results in the pipeline.
**Priya Shah**: root cause: migration step slow; deploys queued behind it.
**Priya Shah**: fix: split migration.
**Priya Shah** [+31m]: metrics back to baseline. resolving. ✅
```

Each of the six messages does one job in the record.

1. **Alert.** The bot reports at 14:38 that `deploy-lag` is firing and points to #ci-alerts.
2. **Acknowledgement.** A named responder takes the alert with "on it."
3. **Investigation.** One line lists three checks: the error rate by release tag, a diff of the release against the previous one, and the canary results in the pipeline.
4. **Root cause.** The responder finds that a migration step was slow and that deploys queued behind it.
5. **Fix.** The remedy is to split the migration.
6. **Confirmation.** In a message stamped `+31m`, the responder reports that metrics are back to baseline and then resolves the incident.

The order in the final line matters to the pattern the thread models: recovery is confirmed in the metrics first, and the incident is closed after that.